# Troubleshooting: "Not run" and "Ran anyway" lines when a Claude Code skill loads

These symptoms involve `PreSkillShellCommand` hooks (Claude Code v2.1.332 or later), which run before injected commands, the shell commands that a skill executes while it loads.

**After typing a skill's name, the terminal shows `Not run in /<name>`.**
A hook blocked one of the skill's injected commands. Exiting 2, returning `permissionDecision: "deny"`, and returning top-level `decision: "block"` all have this effect. The skill itself loaded. Where the command's output would have been, Claude reads `[not run: blocked by hook: <reason>]`.

**The terminal shows `Ran anyway in /<name>`.**
The hook failed or timed out, and the command executed regardless. That is the default for `command`, `http`, and `mcp_tool` hooks on this event. A script that exits 1 with no JSON output counts as failed, so change it to exit 2 if you meant to block. To keep commands from running after a failure or timeout, set `"onFailure": "block"` on the hook.

**A timeout blocked a command although `onFailure` isn't set.**
Check whether this is a Code Mode session in which Claude has already run code. In that situation a timeout blocks by default.

**The block doesn't show the explanation you wrote.**
Each blocking method takes its reason from a different place:

| Method | Where the reason goes |
| :- | :- |
| Exit 2 | stderr |
| `permissionDecision` | `permissionDecisionReason` |
| Top-level `decision` | `reason` |

If the reason is in the right place, check for a Remote Control connection. While one is connected, blocking still works, but the reason is hidden from both you and Claude. Look for it in the debug log.